Consider a Claude Managed Agents agent that edits files with its built-in tools and also talks to a GitHub MCP server. Letting the server evaluate the built-in calls is the recommended setup, so `agent_toolset_20260401` gets the `auto` permission policy. The MCP calls go to an outside service, and under `auto` some of them could run unreviewed by anyone. The `mcp_toolset` therefore stays on `always_ask`, its default, where each call waits for approval. Change that only if the user wants fewer approvals.